Anthropic's Plugins API covers six tasks for a Claude Enterprise organization. With it, the organization can take inventory of its plugins, publish plugins and new versions from its own pipelines, pick the version that members are served, control who can use each plugin, download plugin files for review, and check a Git marketplace before connecting it. Access is limited to Claude Enterprise. Claude Platform (Claude Console) organizations cannot use the API, and neither can organizations that have HIPAA readiness enabled.